**Comparison: Limble and Onshape as vendor-published MCPs**

The custom-connector skill of Anthropic's Claude for Manufacturing plugin names two vendors that publish their own MCP server: Limble and Onshape. Both appear in the *Vendor-published MCP* table of `reference/known-systems.md`, which is separate from the setup-steps table in the same file that covers the plugin's four supported connectors.

| | Limble | Onshape |
|---|---|---|
| First action | A Limble Super User generates an API key at Settings → Configuration → API Keys | Opt in to Onshape Labs |
| What follows | The secret is shown once; client ID and secret are sent as the `Limble-Client-ID` and `Limble-Client-Secret` headers | Subscribe to the FeatureScript MCP Server app |
| Configuration | `LIMBLE_CLIENT_ID` and `LIMBLE_CLIENT_SECRET` are set in the environment the connector runs in | No admin step is given, because none is documented |
| Open point | Write scope for closing out work orders isn't confirmed publicly | Cost is not public and is unconfirmed |

For Limble the skill also states the result. Its hosted MCP is Tier 1, the vendor MCP rung, so nothing has to be built, although it is outside the four supported connectors and is added for the individual plant. Assets, work orders and maintenance history arrive in real time. Because of the unconfirmed write scope, the plan is that `breakdown-diagnosis`, another skill in the plugin, drafts an update for the technician to apply and does not update the ticket itself.

One rule governs both vendors and the supported connectors alike. Claude is told to quote setup steps word for word from the relevant table row, never to paraphrase a row, and never to add a step the row does not contain. The skill gives "install it from the connector directory" and "sign in and authorise" as examples of additions that are not allowed.